On the Claude API, Claude Fable 5.1 normally handles a request that names several things to fetch by issuing the tool calls in parallel, which means one response contains all of them. A prompt that lists two files to read is a typical case. Making one call per turn is the exception for this model. It might show up in coding and computer-use loops where the next independent steps follow from the task without being spelled out in the request.